Calling the server directly from a terminal is how a wedding-planning studio's developer has been "testing" that Claude can see vendor calendars. The server answers, but the request never involved Claude.

A Claude Enterprise MCP tunnel is tested with a real tool call, made by a member of your organization once the server has a connector. Ask one of the planners to do three things:

1. Find the vendor-calendar connector in their connector settings in claude.ai.
2. Click **Connect** to sign in.
3. Ask Claude to use one of the connector's tools.

Within 2 minutes of the call, read the proxy's log. On Docker Compose, from the deployment directory:

```bash
docker compose logs --since 2m mcp-proxy | grep "request completed"
```

The tunnel works if the line with the connector's hostname in `request_host` has `status` `200` or `202` at the time of the request.